**The `remotes` property in `server.json`**

`remotes` is the `server.json` property through which the MCP Registry (currently in preview) supports remote Model Context Protocol servers. It holds an array, and each entry has a `type` and a `url`:

```json
"remotes": [
  {
    "type": "streamable-http",
    "url": "https://analytics.example.com/mcp"
  }
]
```

One requirement is strict: a remote server MUST be publicly accessible at the URL it specifies.